**Restoring a missing `ssh-keygen.exe` for Claude Desktop on Windows**

When SSH remote sessions fail because `ssh-keygen.exe` can't be found, search in two places. One is beside the program named by `sshClientPath`, if that setting is configured. The other is the `PATH` of the user who runs Claude Desktop, checked from a freshly opened PowerShell or Command Prompt window:

```text
where.exe ssh-keygen
```

If the program is in neither place, the fix is Win32-OpenSSH 9.4 or later. After installing it, repeat the `PATH` check, then quit Claude Desktop and open it again.